`BetaMessage` and `BetaStopReason` are the beta counterparts of `Message` and `StopReason` in the Claude API Java SDK. The beta pair is defined in `com.anthropic.models.beta.messages` and is used with `client.beta().messages()`. The non-beta pair is defined in `com.anthropic.models.messages` and is used with `client.messages()`. In each pair, the first type represents the response and the second represents the stop reason.

```java
// beta
import com.anthropic.models.beta.messages.BetaMessage;
import com.anthropic.models.beta.messages.BetaStopReason;

// non-beta
import com.anthropic.models.messages.Message;
import com.anthropic.models.messages.StopReason;
```